While cleaning up a contract-summary tool for a real-estate brokerage, a developer finds the same beta header attached to every upload and to every message that points at an uploaded lease. He wonders whether deleting it is safe.

The header is `files-api-2025-04-14`, and it stopped being required on August 19, 2026, when the Files API came out of beta on the Claude API. That covered requests to the `/v1/files` endpoints and Messages API requests that reference an uploaded file.

Deleting it has a side effect on `/v1/files` calls. Requests that still sent the header kept working but returned the previous response format, while requests without it used the current format, which includes `expires_at` on file objects and `page` and `next_page` pagination. He should update the code that parses `/v1/files` responses in the same change that removes the header.